**I thought `clear_tool_uses_20250919` wiped the whole tool exchange, given the name. Why are my tool call parameters still being kept?**

Despite "tool uses" in the name, this Claude API context editing strategy clears only tool results by default. The tool calls, meaning the tool use parameters that Claude supplied, remain in the context.

To clear both results and calls, set `clear_tool_inputs` to `true`. With that option on, the strategy removes the tool use parameters in addition to the results. Left at the default, an agent that ran a search would lose the old search output but keep the call containing its query. With `clear_tool_inputs` set to `true`, both are cleared. Context editing is in beta, so the request also needs the `context-management-2025-06-27` beta header.